**Why are there two `allowed_hosts` lists?**

*New here. My Claude Managed Agents environment has `allowed_hosts`, and my vaulted API key has `networking.allowed_hosts`. Do I really repeat the domain in both?*

Under `limited` environment networking, yes. The list on the environment-variable credential controls which requests use the secret, meaning where the sandbox's placeholder gets replaced with the real value. It gives the agent no network access at all.

Reachability comes from the environment, which must either use `unrestricted` networking or include the host in its own `allowed_hosts`. For a Notion key, `api.notion.com` therefore has to be permitted by the credential and by the environment. When either layer lacks the domain, the secret-substituted request fails, so check both when you debug one.